An operations analyst at a law firm notices that a nightly Zoom sync broke the week after a paralegal left. The paralegal had originally authorized the app, and Zoom now says the token's owner doesn't exist.

The Zoom plugin, a partner-built Claude plugin in anthropics/knowledge-work-plugins, describes this in its OAuth error reference as error 4735, "The owner of the token does not exist." The user ID of the token doesn't exist. That ID is stored in the token's `uid` field. The reference says this might happen if the refresh token, the token an app uses to renew access, was issued for a user who has since been removed from an account.

The recommended step is to verify that the `uid` for the token is valid and entered correctly.